**Experiment plan: a fair comparison of Claude Opus 4.7, Claude Opus 5.6 and Claude Fable 5.2**

*Goal.* Score three models on the same question set through the Claude API without letting defaults or dates skew the result.

*Control for effort.* All three use adaptive thinking, where the amount of thinking is the model's decision and the effort parameter influences it. Left unset, effort is `high` on Claude Opus 4.7 and `medium` on Claude Opus 5.6. Claude Fable 5.2 is the single current-lineup model whose default matches that of Claude Opus 4.7. We will set effort explicitly in every run and log the value.

*Note the thinking mode.* Adaptive thinking is always on for Claude Opus 5.6 and Claude Fable 5.2, whereas Claude Opus 4.7 is listed as adaptive without that qualifier. Extended thinking, the hand-set `budget_tokens` mode of earlier models, is another mechanism and is outside this experiment.

*Control for dates.* A reliable knowledge cutoff marks how far a model's knowledge is at its fullest and most dependable. For Claude Opus 4.7 it is January 2026, the same month as its training data cutoff. Claude Fable 5.2 reaches June 2026 and Claude Opus 5.6 reaches October 2026. Questions about events after January 2026 get a separate score.

*Hold sizes constant.* Each model has a 1M-token context window and a 128K max output on the synchronous Messages API, so prompts need no trimming per model.

*Report cost beside score.* Base input and output prices per million tokens are $5 / $25 for Claude Opus 4.7, $4 / $20 for Claude Opus 5.6 and $8 / $40 for Claude Fable 5.2, the one current model priced above Claude Opus 4.7.